While working through the Skills Cookbook in anthropics/claude-cookbooks, a backend developer edits one of the helper functions for downloading files, saves it, and reruns a notebook cell. The output is identical to before, as if the edit never happened.

The helpers live in `file_utils.py`, the module that holds the cookbook's Files API helper functions. The guide `skills/CLAUDE.md` lists this as a known gotcha: changes to `file_utils.py` are not reflected in notebooks that are already running. It offers two fixes. The developer can restart the kernel, or reload the module in place:

```python
import importlib
importlib.reload(file_utils)
```

After either step, the running notebook picks up the edited version of `file_utils.py`, and the developer can test the change.